Last Tuesday's experiment went through without an error, so the developer of a community-theater rehearsal scheduler on Claude Fable 5.1 is about to delete the exception handler. The experiment had changed a conversation's system prompt and resent the old thinking blocks.

The handler should stay. On Claude Fable 5.1, a request that fails the prefix check, meaning content before a thinking block changed after Claude produced it, can get a 400 error or none. One test result says nothing about later requests.

Code that leaves `prefix_mismatch_behavior` unset on the Claude API needs both paths. It catches the 400 error, and it watches for failing blocks that reached Claude by sending the beta header `thinking-binding-controls-2026-08-01` and logging `thinking_mismatch_allowed` entries in `input_transformations`. For a single predictable result, the developer can make the integration append-only or set `prefix_mismatch_behavior` on every request that has thinking on.